**Q: I'm attached to a Claude Code background session where a `/loop` is waiting. Can I leave without ending it? I thought `Ctrl+C` always cancelled these.**

In an attached background session it doesn't. When Claude is idle, press `Ctrl+C` twice on an empty prompt to detach. A self-paced loop (one where Claude chooses the interval) that is waiting for its next iteration keeps running, and that iteration starts on schedule. Detaching with `Ctrl+C` without stopping the loop requires Claude Code v2.1.295 or later. If you want the loop gone, press `Esc` before you detach. Your expectation does fit other sessions, where `Ctrl+C` stops a self-paced loop while Claude is idle.